Restrictions for Covered Models are the exception to keep in mind when file viewing and editing by Claude is used with zero data retention (ZDR). With that caveat attached, the feature is eligible for ZDR on Claude Platform. Its commands are carried out on the client side, inside the environment that the developer operates. The feature in question is the text editor tool, supplied under the name `str_replace_based_edit_tool`.